Getting long histories condensed both in direct Messages API calls and in Managed Agents sessions requires a platform that lists compaction (beta) for the two APIs. Neither Amazon Bedrock nor its bedrock-runtime listing qualifies, as they cover the Messages API only. Where both are offered, Managed Agents takes every model from the platform's Messages API list, plus Claude Haiku 4.5. The platforms that fit are Claude Models on Google Cloud (Anthropic managed), Claude Platform on AWS and the Claude API.